Lucía is building a small internal dashboard with one row per federation rule in her company's Anthropic organization. Clicking a row should show the workspaces where that rule is switched on, and she needs to know how to tell the API which rule she means.

She uses the Claude API's beta List Federation Rule Workspaces endpoint, which identifies the rule through a single path parameter. That parameter is `federation_rule_id`, a string holding the ID of the federation rule, and it goes inside the URL:

```
GET /v1/organizations/federation_rules/{federation_rule_id}/workspaces
```

Her dashboard inserts the clicked rule's ID into that position and makes one call for that rule. The request must carry an OAuth access token with the `org:admin` scope, as Admin API keys are not accepted. The result contains explicit per-workspace enablements only.